A craft brewery keeps batch logs as text files, and the developer of its assistant wrote a dispatcher that waits for actions called `read`, `edit` and `write`. None of the branches ever fires.

Those names don't exist in Claude's text editor tool. On the Messages API, each call arrives as a `tool_use` content block in a fixed shape:

```json
{
  "type": "tool_use",
  "id": "toolu_01A09q90qw90lq917835lq9",
  "name": "str_replace_based_edit_tool",
  "input": {"command": "view", "path": "batch_112.txt"}
}
```

The `command` value inside `input` is exactly one of `view`, `str_replace`, `create` or `insert`, and `path` accompanies all four. Other fields depend on the command: `view_range` (optional) for `view`, `old_str` and `new_str` for `str_replace`, `file_text` for `create`, and `insert_line` with `insert_text` for `insert`. The dispatcher should branch on those four strings.